**Extended thinking in the Claude API**

Extended thinking is Claude's advanced reasoning feature. It gives the model time to work through a complex problem before it generates its final response. Claude Academy's course "Building with the Claude API" compares it to scratch paper: the working is written out, and the developer can read the reasoning that led to the answer. That visibility helps with transparency, and the extra reasoning often results in better quality responses.